**Q: Our CI runner has federation environment variables plus a leftover `ANTHROPIC_AUTH_TOKEN`. Which one does the Anthropic Terraform provider pick?**

The leftover token, unless something even higher on the list is set. The provider goes through these sources in order and uses the first credential it finds:

1. `profile`, `api_key` or `auth_token` in the provider block
2. `ANTHROPIC_API_KEY`
3. `ANTHROPIC_AUTH_TOKEN`
4. the profile named by `ANTHROPIC_PROFILE`
5. the federation environment variables
6. the active profile

Federation variables sit fifth, so `ANTHROPIC_AUTH_TOKEN` shadows them. For federation to be used, items 1 through 4 have to be absent on the runner. Conversely, a credential written in the provider block beats every environment variable.